When a project changes hands at a construction-estimating firm, the app relabels the running agent session with the new team's name. That update now fails with a `400` error. The firm's self-hosted Claude Managed Agents server uses the team label to obtain temporary credentials for its gateway.

The label is forwarded session metadata: a metadata key that the server forwards to get short-lived gateway tokens. On a self-hosted server configured this way, forwarded metadata can't change. An update returns a `400` error if it adds, changes or removes a forwarded key.

Those keys must be set when the session is created. The app therefore needs to know the team before it creates the session, and it can't fill in the key later. For a handover, it creates a new session with the new team's value.